**When tmux hides the editor from Claude Code**

Rafael runs tmux inside his editor's built-in terminal. His teammate's Claude Code links up with the editor as soon as it starts, but his never does.

By default, Claude Code connects to an IDE automatically when it is launched inside a supported IDE's integrated terminal. That detection can fail, for example when tmux obscures the parent terminal. Setting `CLAUDE_CODE_AUTO_CONNECT_IDE` to `true` forces a connection attempt in that case:

```bash
export CLAUDE_CODE_AUTO_CONNECT_IDE="true"
claude
```

The opposite need has a value too. Someone who launches Claude Code in the integrated terminal and wants no automatic connection sets the variable to `false`. Whichever value is chosen, the variable takes precedence over the `autoConnectIde` global config setting.